**Updates and reviews compared in the Lattice plugin for Claude**

Lattice's listing on the Claude marketplace describes what its Lattice MCP connection offers to two audiences. For employees, the stated benefit is submitting updates. For managers, it is drafting stronger reviews and preparing for people conversations. In both cases, Lattice says, the work happens without leaving the Claude conversation. The plugin's tool list contains a set of names for updates and a set for reviews, and the two sets differ in size.

| | Updates | Reviews |
|---|---|---|
| Who the listing associates with the task | Employees | Managers |
| What Lattice says they can do | Submit updates | Draft stronger reviews |
| Tools named for the subject | 3 | 8 |

The three update tools are `list-updates-for-employee`, `get-current-update-draft` and `save-draft-update`. Two of these three names mention a draft.

Eight tools carry "review" in their names. Three of them mention drafts: `get-draft-reviews`, `save-draft-review` and `validate-draft-review`. Two end in "for-reviewee": `get-review-context-for-reviewee` and `get-review-packet-for-reviewee`. The other three are `find-reviews`, `get-review-cycles` and `submit-review`.

Set side by side, the groups share one naming pattern: `save-draft-update` has a counterpart in `save-draft-review`. They differ in that the review group has names beginning with `validate` and `submit`, and the update group has neither. The names in the update group begin with `list`, `get` and `save`.